**When an upstream refuses adaptive or enabled thinking**

A request from Claude Code through an LLM gateway might carry this field:

```text
thinking: {"type": "adaptive"}
```

If the model provider answers with a `400` stating that `adaptive` isn't supported, the client resends once with `enabled`, and the reverse happens when `enabled` is refused. The `thinking` field itself stays. The swap then holds for that model until the developer exits Claude Code. This switch of `thinking.type` exists from v2.1.121; earlier versions let `thinking.type.enabled is not supported` through to the developer.